Martin manages the office at a small architecture firm in Chicago and keeps a spreadsheet of the add-ons his colleagues use with Claude. One column records the tools each add-on brings. A designer has asked to use a travel planner for site visits, and Martin needs the exact tool names for her row.

The add-on is the Expedia plugin from the Claude marketplace, which searches flights and hotels with real-time prices and availability. It provides three tools:

```
search_hotels
search_flights
get_hotel_pdp_offers
```

Martin copies the three identifiers exactly as written, in lowercase with underscores. Two of the names refer to hotels (`search_hotels` and `get_hotel_pdp_offers`) and one refers to flights (`search_flights`). In his notes column he adds that booking continues on Expedia and that the plugin is currently available for travelers in the US.